`Artifacts need a claude.ai login` is the Claude Code error for a refused artifact publish or read. The session has no claude.ai login that it can use for artifacts. One form of the message reads:

```text
Artifacts need a claude.ai login. Run /login and select "Claude account with subscription", then retry — the "Anthropic Console account" option does not provide claude.ai credentials.
```

Run `/login` and choose **Claude account with subscription**. Choosing the Console option won't resolve the error.